A deamidation site in the binding interface can be grounds for dropping a miniprotein binder candidate mid-run, and a hydrophobic free face can be grounds for redesigning one. Either decision would show that the validation checks steered which designs were kept, and were not merely reported once the run was over. A user reading the Claude Code transcript is told to look for decisions of this kind. The two cases are the examples given in step 4 of Route A of the Binder Gauntlet guide, which documents the binder-gauntlet skill in anthropics/life-sciences.